**Q: I'm often halfway through typing a long prompt in Claude Code when I realize I want a different model. Is there a keyboard shortcut for switching right then?**

There is, as of Claude Code 2.0.65. That release added the ability to switch models while writing a prompt, and the key combination depends on your operating system. On Linux and Windows, the shortcut is alt+p. On macOS, it is option+p. If you work on both a Mac and a Linux or Windows machine, the letter stays the same and only the modifier key differs.